**Removing quotes from a text setting**

A text value in a Claude Code plugin's `.local.md` settings file may be wrapped in double quotes. The expression `sed 's/^"\(.*\)"$/\1/'` removes them, and it comes last in a pipeline that first isolates the field from the extracted YAML frontmatter held in `FRONTMATTER`:

```bash
VALUE=$(echo "$FRONTMATTER" | grep '^field_name:' | sed 's/field_name: *//' | sed 's/^"\(.*\)"$/\1/')
```

Anthropic's `plugin-settings` skill presents this line as its method for string fields.